When a Zoom integration is broken, or when a user wants Zoom-hosted MCP for an AI workflow, the Zoom plugin for Claude has a designated skill for each case. The plugin is partner-built and sits in the anthropics/knowledge-work-plugins repository on GitHub, and its default entry skill, `start`, holds the table that makes the assignment. Debugging a broken integration leads to `debug-zoom`; using Zoom-hosted MCP for AI workflows leads to `setup-zoom-mcp`.